The Claude Tag API, a beta for Claude Enterprise organizations only, lets an admin manage a Claude Tag Bundle's GitHub repositories from the organization's own systems, but it doesn't cover every Bundle. Some Bundles can't be changed through the API at all. Those Bundles are edited in claude.ai instead. A Bundle can give Claude access to repositories wherever it is attached in Slack.